**What unit is the session duration in?**

*Our feed shows the enterprise session duration changing to 86400. That can't be minutes, right? I'm new to this API.*

It is seconds, so 86400 equals 24 hours. Anthropic's Compliance API (`GET /v1/compliance/activities`) tracks changes to the enterprise account session duration setting with an update of type `account_session_duration_seconds`. You find it in the `updates` array of a `ClaudeOrganizationSettingsUpdated` activity.

The duration after the change is in `current_value`, and the duration before it is in `previous_value`. Both are numbers of seconds, and both are optional and can be null. This example entry shows a change from 48 hours to 24 hours:

```json
{
  "type": "account_session_duration_seconds",
  "current_value": 86400,
  "previous_value": 172800
}
```